A procurement manager is asked to approve a second code-scanning tool, although the company already pays for one. She wants a plain account of how the two differ.

Anthropic's explanation for Claude Security begins with how existing tools work. According to Anthropic, traditional security tools often use rule-based pattern matching. That approach catches known vulnerability patterns, but it can produce high false positive rates, meaning many alerts that are not real problems, and it can miss complex issues.

Claude Security, which scans with Claude Mythos 5.1, is described by Anthropic as reasoning through code like a security researcher. It can read Git history, trace data flows, and understand business logic, and Anthropic says it does so "to find real vulnerabilities and generate real fixes." The manager should note that this comparison is Anthropic's own.